The `waypoints/` directory is where Anthropic's clinical-trial-protocol-skill (anthropics/healthcare repository) stores all of its analysis data, as JSON or markdown files. Four of those files are JSON, holding intervention information, research results, protocol metadata and the sample size figure:

```
waypoints/
├── intervention_metadata.json           # Intervention info, status, initial context
├── 01_clinical_research_summary.json   # Similar trials, FDA guidance, recommendations
├── 02_protocol_metadata.json            # Protocol metadata
└── 02_sample_size_calculation.json      # Statistical sample size calculation
```

The directory also contains markdown files with the protocol text.